A solo founder plans to spend her weekend prototyping a tool that reacts to Zoom meetings while they are in progress. On Friday evening she wants a checklist so that nothing blocks her on Saturday morning.

The Zoom plugin for Claude, part of Anthropic's knowledge-work-plugins repository, lists three prerequisites on its use-case page for Zoom RTMS (Realtime Media Streams), the WebSocket access to live meeting media:

- The RTMS feature enabled on the app
- A webhook endpoint
- A WebSocket client

The last two items line up with steps in the RTMS flow. The webhook endpoint is where the `meeting.rtms_started` event arrives. The WebSocket client is what connects to the Signaling WebSocket and then the Media WebSocket to receive audio, video, transcript, chat and share data. The page's longer connection example loads the `ws` library as its client.